Marco's OAuth provider issued him a client secret and states that it must arrive in the form body of token requests, not in a Basic authentication header. He is wiring an accounting agent to the provider's MCP (Model Context Protocol) server and wants token renewals sent that way.

The setting is `refresh.token_endpoint_auth` on an `mcp_oauth` credential, created with the Claude API's beta endpoint `POST /v1/vaults/{vault_id}/credentials`. It describes how the client authenticates to `token_endpoint`, the URL used to refresh the access token, and has three types:

- `"none"`: no client authentication.
- `"client_secret_basic"`: `client_secret` is sent with HTTP Basic authentication.
- `"client_secret_post"`: `client_secret` is sent in the POST body.

Marco needs the third, placed inside `refresh`:

```json
"token_endpoint_auth": {
  "type": "client_secret_post",
  "client_secret": "CLIENT_SECRET"
}
```

Both secret-based types require `client_secret`, 1 to 512 characters long.